An agent object in Claude Managed Agents (beta) exposes both `id()` and `version()`, and a new session can state both values in its reference to that agent. The agent has to exist before the session is created. In the Anthropic Java SDK, the pair is set on `BetaManagedAgentsAgentParams.builder()`, and the result is passed to `.agent(...)`.

```java
var agentRef = BetaManagedAgentsAgentParams.builder()
    .id(agent.id())
    .version(agent.version())
    .build();

var session = client.beta().sessions().create(SessionCreateParams.builder()
    .agent(agentRef)
    .environmentId(environment.id())
    .asyncTools(BetaManagedAgentsSessionAsyncToolsEnabledParams.builder().build())
    .build());
```